**Timeouts and blank progress areas in streaming clients on Claude Sonnet 5.6**

Two jobs fall to a streaming client that moves from Claude Sonnet 5.5 to Claude Sonnet 5.6: keeping users informed during a wait, and surviving that wait without a timeout. The gap comes from when thinking summaries arrive. Claude Sonnet 5.6 sends a summary only once the reasoning is finished, whereas Claude Sonnet 5.5 delivered it in a stream as the model reasoned. Other parts of the response are still streamed. This timing change applies to Claude API requests that use `display: "summarized"`, the setting that asks for summarized thinking.